**Canceling while a transcript is processing**

`Esc` and `Ctrl+C`, the keys that cancel a voice dictation in Claude Code, keep working at the prompt after the recording has finished, while its transcript is still processing. Canceling normally discards the transcript and restores the prompt's earlier contents. There is one exception: a prompt that the user edited or submitted during recording or processing stays as the user left it.